**Scheduling the migration around live sessions**

Upgrading GKE one day and finishing the sandbox changes days later leaves self-hosted Claude Managed Agents exposed throughout, because sandboxes may fail at any point between the cluster upgrade and the last migration step. Do the work while session activity is low, after a trial run on staging. If Argo CD or a similar tool syncs the cluster automatically, disable that sync and keep it off until its source reflects what you changed. These precautions belong to the move from Agent Sandbox `v1alpha1` to `v1beta1`.